# Worked example: one release that drops a plugin and adds a private one

An operator of a Claude Code plugin marketplace wants to retire `legacy-linter` and publish `my-plugin`, a zip held in a private registry. The new `marketplace.json` omits the linter's entry and adds an `archive` entry:

```json
{
  "name": "your-marketplace",
  "owner": { "name": "Your Org" },
  "forceRemoveDeletedPlugins": true,
  "plugins": [
    {
      "name": "my-plugin",
      "strict": false,
      "source": {
        "source": "archive",
        "url": "https://registry.example.com/plugins/my-plugin-2.1.0.zip"
      },
      "headersHelper": "/opt/bin/mint-registry-token.sh"
    }
  ]
}
```

**The new plugin.** `headersHelper`, available from Claude Code v2.1.238, names a command that prints HTTP headers for the download. It is a sibling of `source`, and any entry that sets it must also carry `"strict": false`. The operator tests the entry from a shell:

```bash
claude plugin install my-plugin@your-marketplace
```

Claude Code displays the command and the archive URL, then waits. The zip is fetched only after the operator accepts.

**The old plugin.** Because `forceRemoveDeletedPlugins` is `true` at the top level, Claude Code uninstalls removed plugins instead of leaving copies behind. Once a user's marketplace copy has the change, the next session start compares installed plugins with the entries and the `renames` map. `legacy-linter` is neither listed nor renamed, so it is treated as removed.

| How the user had `legacy-linter` | Result |
| :- | :- |
| User scope | Uninstalled |
| Project or local scope, in the folder where the session started | Uninstalled |
| Project or local scope, in another folder | Untouched by this session |
| Only through managed settings | Stays installed |
| `github` or `git` marketplace source whose `path` is not `.claude-plugin/marketplace.json`, on v2.1.348 or later | Stays installed |

Users who lose the plugin see it in `/plugin`, on the **Installed** tab, under **Needs attention**.